The Fastmail MCP server, listed in the Claude marketplace, is described by Fastmail as "another API sitting alongside IMAP, CalDAV, and CardDAV". The difference that Fastmail draws concerns who the API is for: instead of being designed for mail apps or calendar clients, it is designed for AI models to use directly. MCP is an open standard for how AI clients talk to external data and tools.